# Questions and answers: why does a new thread repeat a mistake I corrected?

These answers cover project memory in Claude Code Projects (public beta), where Claude runs each task of a project as a thread.

**I corrected one thread. How do later threads learn it?**
Tell Claude to remember the correction as well. It then goes into project memory, and later cloud threads start with it.

**What is project memory?**
It is a set of files holding Claude's notes about the project, such as requirements, decisions, and pitfalls. Ask Claude to remember or forget something in the project conversation or in any cloud thread.

**How can I check what was saved?**
Open **Project settings > Memory** and read the files. You can delete any file there except `MEMORY.md`.

**Claude isn't reading or saving notes. What should I check?**
Memory must be on in claude.ai. If it's off:

1. Turn on memory in your claude.ai settings, under Capabilities (https://claude.ai/settings/capabilities?highlight=memory).
2. Restart Claude.
3. Start a new thread.

**The memory setting won't turn on.**
On a Team or Enterprise plan, ask an Owner to allow memory for your organization or for your role.

**Is this the same memory my local sessions use?**
No. The auto memory of local Claude Code sessions is separate from project memory.

**Does a thread on my own computer get these notes?**
A thread that runs on your computer through Remote Control starts with the project's instructions, but without the project's memory files loaded.